To halve costs, a product manager at a résumé-builder site suggests queuing customers' rewrite requests at the Claude API's discounted asynchronous rate and promising delivery on a fixed schedule while the customer watches a progress screen.

The discount comes from batch processing, which takes 50% off every token in a request. Its results arrive asynchronously within 24 hours, and that window is an expiry, not an SLA: it marks a limit on the batch and is no service commitment on which to build a customer promise. User-facing work should therefore stay synchronous.

Customer rewrites remain ordinary requests. Batches suit the site's unattended work, such as an evaluation run of a new prompt, a backfill of tags on old templates or a scheduled job.